Priya, a finance analyst at a logistics firm, wants a day-by-day chart of what each colleague spends on Claude. She pulls per-user costs, but every row's start time is null, so she has nothing for the horizontal axis.

She is calling the legacy Get Per-User Cost endpoint, `GET /v1/organizations/analytics/user_cost_report`, which requires a Claude Enterprise plan and an API key with the `read:analytics` scope. A row's `starting_at` is the inclusive start of its UTC time bucket, written as an RFC 3339 timestamp, and it stays null unless the `bucket_width` query parameter is set. Priya should choose `1d`, `1h` or `1m` and add `ending_at`, which becomes required:

```bash
curl -G https://api.anthropic.com/v1/organizations/analytics/user_cost_report \
    -H 'anthropic-version: 2026-10-21' \
    -H "Authorization: Bearer $ANTHROPIC_API_KEY" \
    -d 'starting_at=2026-09-01T00:00:00Z' \
    -d 'ending_at=2026-09-08T00:00:00Z' \
    -d 'bucket_width=1d'
```

One user may now span several rows, one per day with usage. New integrations should use `GET /v1/organizations/analytics/cost` instead.